**Deleting a Managed Agents session with an open workflow run**

Deleting a Claude Managed Agents (beta) session while a workflow run is open might return a 400 error, even if the session is `idle`. It might also succeed, and in that case no `workflow_run` event reports the end of the session's runs. The safe order has two steps. First, send a `user.message` asking the agent to stop its runs, or wait for each run to end. Second, delete the session once its status is `idle`.